**Keep-alive pings arrive, yet the stream still ends**

Elif operates a Claude apps gateway. A developer's Claude Code reply stalled for roughly twelve minutes while the gateway kept sending its small still-alive signals, and then the stream was aborted. She expected the signals to hold it open indefinitely.

The timer that fired is the event-level watchdog, which aborts a stream when no response events parse, after 300 seconds by default. Where Claude Code's byte-level watchdog (the timer for silence on the wire) runs on a connection other than Amazon Bedrock, arriving bytes, keep-alive pings included, also reset the event-level watchdog. They do so only for a limited time without a parsed event.

That time is about five minutes when bytes arrive at least every 10 seconds. On a Claude apps gateway's 15-second pings it is about 7.5 minutes, so a pings-only stream ends after about 12.5 minutes at the default timeout.